**Edit config for imported local MCP servers**

**Edit config** in Claude Desktop on third-party (3P) locates the config file where a user enters environment variable values or changes paths for local MCP servers imported from another device. It is under **Settings > Developer**. If Settings has no **Developer** page, go to **Settings > Desktop app**, click **Manage** next to **Extensions**, and click **Edit config** under **Local MCP servers**. Quit Claude Desktop before making changes, because an open app can overwrite them. Edit and save the file in a text editor, then open the app again.